**Four tool-use additions to the Claude API, and what each one controls**

Tool use lets Claude request actions through tools supplied with a request. Between October 2024 and January 2025, four releases addressed different parts of that workflow.

| Date | Addition | What it governs |
|---|---|---|
| October 3, 2024 | `disable_parallel_tool_use` | How many tools Claude uses |
| October 22, 2024 | Computer use tools | Tools that Anthropic defines |
| November 20, 2024 | Tool use in the Console Workbench | Where tool use can be tried |
| January 15, 2025 | Prefill with tools | How the response begins |

**Count.** Parallel tool use means that Claude calls several tools at once. The October 3 switch turned this off and ensured that Claude used at most one tool. The flag belongs inside `tool_choice`, as this fragment shows (the other contents of the field are omitted):

```json
"tool_choice": {
  "disable_parallel_tool_use": true
}
```

"At most one" is a ceiling on tool calls.

**Origin.** The computer use tools were defined by Anthropic. They were added to the API for use with the upgraded Claude Sonnet 3.5, which became available on the Claude API on that same October 22.

**Place.** The Workbench, part of the Console, added support for tool use on November 20.

**Opening words.** To prefill is to write the start of Claude's response yourself. The January 15 release made prefilling possible in requests that use tools.